Approval is needed before an MCP server's skill first loads in Claude Code, and once more for each new version of that skill, whenever the mode is something other than auto or bypass. Auto mode, the default, and bypass mode differ because they can load a skill without asking unless an ask rule or the connector's Ask setting applies. These rules govern Anthropic's Skills over MCP beta.